**Why a test setting should not be merged early**

Suppose a replay script reveals that a re-rendered system prompt invalidates thinking blocks on Claude Haiku 5.5, a model with preserved thinking. The script affected no live user, because enforcement was requested one request at a time. If a developer copies that setting into the shared request builder before the prompt bug is fixed, all conversations with edited history begin to lose reasoning or fail immediately. The setting in question is the Claude API request field that takes `drop_block` or `error`.